**Q: Where does `/ip-legal:fto-triage` save its memo?**

The freedom-to-operate triage skill in Anthropic's claude-for-legal ip-legal plugin uses one of two locations. When matter workspaces are enabled and a matter is active, it writes the memo inside that matter's folder:

```
~/.claude/plugins/config/claude-for-legal/ip-legal/matters/<matter-slug>/outputs/fto-triage-<subject-slug>-YYYY-MM-DD.md
```

With an active matter, the skill also has Claude append a one-line entry to the matter's `history.md`.

In any other case, the memo goes to the plugin's general outputs folder, and Claude is told to surface the path so that you can find the file:

```
~/.claude/plugins/config/claude-for-legal/ip-legal/outputs/fto-triage-<subject-slug>-YYYY-MM-DD.md
```